To list, fetch, create, update, resolve or escalate a ticket from Claude, there is a matching tool for each action: `list_tickets`, `get_ticket`, `create_ticket`, `update_ticket`, `resolve_ticket` and `escalate_ticket`. Reading a ticket's comments goes through `list_ticket_comments`, and posting one goes through `add_comment`. These eight tools belong to Risotto, a plugin in the Claude marketplace.